A server that wants to describe the audience, the priority or the modification time of content in a prompt template has a way to do so in the Model Context Protocol (MCP). Version 2026-07-28 of the specification allows this metadata on prompt message content of any type, whether `text`, `image`, `audio`, `resource_link` or `resource`. The metadata is known as annotations, and including it is optional.